The Messages API is the API format that an Anthropic-format LLM gateway implements for Claude Code. An LLM gateway is a service that receives Claude Code's model requests and forwards them upstream. Claude Code selects this format through `ANTHROPIC_BASE_URL` and calls `/v1/messages`. The `/v1/messages/count_tokens` endpoint is optional; without it, Claude Code estimates context usage from character counts. The gateway must forward the `anthropic-beta` and `anthropic-version` request headers unchanged, plus `Authorization` when a claude.ai login authenticates the request to Anthropic.